During a task in the Claude Desktop app configured for your own inference provider, three boundaries apply to tool execution. A hardened virtual machine (VM) runs the shell commands, the folders you allowed limit file access, and your egress allowlist limits web fetches. The local VM sandbox for code execution is identical to the one in standard Claude Desktop. This is how sandboxed tool execution works for tasks in Claude Desktop on third-party (3P).